A procurement lead with offices in Berlin knows of a dozen AI tools in the company but has time during setup to describe only a couple.

The cold-start-interview skill of the ai-governance-legal plugin (Anthropic's claude-for-legal repository) offers to inventory just 1-3 AI systems at this stage. If he accepts, it runs the Add flow and the classification walk-through from the plugin's ai-inventory skill for each system and saves the results to:

```
~/.claude/plugins/config/claude-for-legal/ai-governance-legal/ai-systems.yaml
```

He can add the remaining systems later:

```
/ai-governance-legal:ai-inventory add
```

The inventory exists because the skill treats EU AI Act roles as per-system. If he declines, or if a company's jurisdiction footprint excludes the EU, the skill notes that in the config and moves on.